A program manager at a consultancy groups Claude coding work by client label for her weekly status notes. One item has lost its label, and nobody on the team remembers touching it.

The Compliance API activity feed records this kind of change as `ccr_session_tags_updated`. The activity means that the tags on a Claude Code session were changed: a value was set or changed for some tag keys, or removed for others. A session is one coding interaction with Claude, and `session_id` (like "cse_01HX...") says which one was affected.

```
GET /v1/compliance/activities?activity_types[]=ccr_session_tags_updated
```

She finds the entries with the matching `session_id` and reads `actor`. The optional `removed_claude_project_tag_key_ids` array lists tagged IDs of keys whose value was removed, and `set_claude_project_tag_key_ids` lists those whose value was set or changed.